**Q: Claude Code printed "SSH not configured, cloning via HTTPS" while I was setting up a plugin. Did something break?**

Not necessarily. `SSH not configured, cloning via HTTPS` is a notice from Claude Code's plugin system, and what you do about it depends on how the command ended. If the command you ran succeeded, ignore the line, because there's nothing to repair.

The notice matters when the command failed and the repository is private. In that case, set up a git credential helper that stores a token for `https://github.com`. Check the outcome of the command first, then decide whether you need the credential helper.